Before launch, a reviewer reads the code of a running-club training assistant. It lets Claude keep notes on pace goals and race plans between chats, and the backend was copied almost unchanged from a reference example. Every runner's notes land in one shared folder, and nothing checks who is asking.

This is a gap the developer has to close. The Claude API memory tool, which gives Claude persistent files in a `/memories` directory, is client-side, and its reference implementations have no built-in access control. A multi-user system needs two additions in its tool handlers:

1. **Per-user memory directories**, so that each runner's files are kept apart.
2. **Authentication**, so that the handler knows which user a command belongs to.

The handlers should apply both to all six commands: `view`, `create`, `str_replace`, `insert`, `delete` and `rename`. Passwords and tokens stay out of the memory files.